**Getting more time to answer a timed auto mode prompt**

Pressing the Up arrow or the Down arrow holds a timed approval prompt open in Claude Code. Without that key press, the prompt gives you two minutes to respond. This time limit can appear in auto mode once the classifier model that checks Claude's actions has blocked three in a row. You can recognize the countdown by its wording:

```
Claude Code will automatically block this request
```